`client.Messages.Batches.Cancel` and `client.Messages.Batches.ListAutoPaging` surface failures in different places in the Claude Go SDK. Both work on Message Batches, which are Messages API requests run asynchronously. `Cancel` returns `err` next to the batch, so the check follows on the next line. `ListAutoPaging` returns an iterator, and its error is read with `iter.Err()` once the loop is over.

```go
_, err := client.Messages.Batches.Cancel(ctx, batch.ID, anthropic.MessageBatchCancelParams{})
if err != nil {
    log.Fatal(err)
}

iter := client.Messages.Batches.ListAutoPaging(ctx, anthropic.MessageBatchListParams{Limit: anthropic.Int(20)})
for iter.Next() {
    fmt.Println(iter.Current().ID)
}
if err := iter.Err(); err != nil {
    log.Fatal(err)
}
```